Each reply in a tabletop campaign tracker is saved as a plain string, because the display only needs words. The game master's sessions run very long, so the developer has just switched on the server's automatic condensing of old turns and left the saving code untouched.

That code now discards something required. With compaction, a beta Claude API feature on Fable / Mythos 5/5.1/5.2, Opus 4.6+, and Sonnet 4.6+, earlier context is summarized server-side when input tokens reach the trigger (default 150K). The response includes a `compaction` block, which must be passed back on subsequent requests. Keeping only the text drops it.

In the TypeScript SDK (`@anthropic-ai/sdk`), push the whole content array:

```typescript
const response = await client.beta.messages.create({
  betas: ["compact-2026-01-12"],
  model: "claude-opus-5-6",
  max_tokens: 16000,
  messages,
  context_management: { edits: [{ type: "compact_20260112" }] },
});

messages.push({ role: "assistant", content: response.content });
```

Text for the screen can still be extracted separately, as long as the history holds the full content.